`client.beta.sessions.events.stream(session.id)` opens the event stream of a Claude Managed Agents (beta) session in Python. Inside the `with` block, the client sends a `user.message` and then iterates. The loop below prints text from `agent.message`, answers `agent.custom_tool_use`, and leaves on `session.status_idle` only if a `stop_reason` exists and its type is `end_turn`.

```python
with client.beta.sessions.events.stream(session.id) as stream:
    client.beta.sessions.events.send(
        session.id,
        events=[{"type": "user.message", "content": [{"type": "text", "text": "What's the weather in Tokyo?"}]}],
    )
    for event in stream:
        match event.type:
            case "agent.message":
                print("".join(block.text for block in event.content if block.type == "text"))
            case "agent.custom_tool_use":
                result = get_weather(**event.input)
                client.beta.sessions.events.send(
                    session.id,
                    events=[{
                        "type": "user.custom_tool_result",
                        "custom_tool_use_id": event.id,
                        "content": [{"type": "text", "text": result}],
                    }],
                )
            case "session.status_idle":
                if event.stop_reason and event.stop_reason.type == "end_turn":
                    break
```